**Letting an MCP server send the user to a browser flow**

Some MCP (Model Context Protocol) servers need a step to happen in a browser. On a 2026-07-28 protocol connection, such a server can request that Claude Code open that browser-based flow, and if the server cannot confirm completion, no waiting dialog stays behind on the screen. The feature is called URL-mode elicitation, and it shipped in Claude Code 2.1.281 on September 23, 2026.